Trusted-device protection, deletion, ownership by a different organization, and creation by claude.ai for one of its own features are four separate traits of a claude.ai project with a shared result. Any one of them means that a request to read or set the project's tags (cost-reporting labels such as `team` set to `people`) fails with `404`. Further projects beyond these four kinds can fail the same way. The behavior belongs to the project tag endpoints of the Admin API, which eligible Claude Enterprise organizations can use in beta.